Looking up queues and users in a live RT instance is covered by five tools that Claude can call. The queue tools are `get_queue`, `list_queues` and `get_queue_fields`, and the user tools are `lookup_user` and `get_current_user`. They are provided by the Claude marketplace plugin RT (Request Tracker), an MCP server that connects to RT through the REST2 API.